Holding keys down while clicking is done in the browser toolset of Anthropic's beta Messages API by passing a key chord such as "shift", "cmd+alt" or "ctrl+shift". The chord stays held as long as the action lasts, and it goes in the optional `modifiers` string. Alongside it sit a `BetaBrowserClickTarget` called `target`, which is either a viewport coordinate or an element reference, and an optional `tab_id`. These three fields make up the input of both `right_click` and `left_click`.

```json
{
  "name": "right_click",
  "toolset_name": "browser",
  "input": {
    "target": {"type": "coordinate", "x": 300, "y": 200},
    "modifiers": "shift"
  }
}
```